The `ai-readiness` skill in Anthropic's anthropics/financial-services repository has Claude identify the top 2-3 AI leverage points at each portfolio company, and it describes back-office work as usually the fastest to pilot. Its back-office patterns fall into three groups: invoice processing, AP/AR (accounts payable and receivable) matching and expense categorization; contract abstraction for vendor agreements, leases and customer MSAs (master service agreements); and month-end close work such as reconciliations, flux commentary and first drafts of lender reporting.